**Questions and answers: nesting and Anthropic Sandbox Runtime**

Anthropic Sandbox Runtime (srt) sandboxes processes using `sandbox-exec` on macOS and bubblewrap on Linux. Several settings deal with one layer of isolation inside another.

*Is there a setting for Docker environments?*
Yes. `enableWeakerNestedSandbox` is a boolean, false by default, that enables a weaker sandbox mode for Docker environments.

*Can a sandboxed Linux command build a namespace sandbox of its own?*
By default it cannot create user namespaces. The boolean `allowNestedUserNamespaces` lifts that restriction. According to the README, it belongs only where the commands have to sandbox themselves this way, as with `unshare -r` in a build script, a nested bubblewrap, rootless podman or buildah, or a browser with its namespace sandbox.

*What does that option cost?*
`denyWrite` and the mandatory denies should be regarded as not holding against any command run with it. The option can be supplied for a single command, in the configuration passed to `wrapWithSandbox`.

*What happens when srt runs inside another srt sandbox on macOS?*
The README covers this while describing the `default` option. When `SANDBOX_RUNTIME` is set and macOS refuses a second profile, the command runs under the outer sandbox, and only the outer sandbox's rules apply.

*Does any configured path have to be valid from inside the sandbox?*
One does, in the Linux-only `seccomp` option. Normally `applyPath` names an `apply-seccomp` binary that replaces the packaged one, with the packaged binary still used if nothing exists there. With `argv0` set, the program is invoked as a multicall binary dispatching on the `ARGV0` environment variable; `applyPath` is then taken verbatim, gets no existence check, and must resolve inside the bubblewrap namespace.